A municipal library's catalog service keeps a blocklist so that one cleanup agent can never delete records. The rule compares the token's subject string. The library is about to upgrade self-hosted Claude Managed Agents from 0.17.0.

For upgrades from 0.17.0 or earlier, the `sub` claim in agent tokens changes format. A deny rule written for the old format then stops applying without any warning, and the cleanup agent would no longer be blocked by it.

The sturdier rule matches on `agent_id`. A service that trusts several issuers should match on `iss` as well.

If the catalog's rule engine can only use `sub`, the rule must match both the current value and the new format, which ends like this:

```
/issuers/<tenant>/agent/<agent-id>
```

`<tenant>` is normally `default`.